# Decision Guide: Setting WhoId and WhatId on a Salesforce Activity

Each call, email or meeting that the `crm-autopilot` skill (part of Anthropic's small-business plugin) logs in Salesforce can point at a person and at a business record. `WhoId` holds a Contact or Lead `Id`. `WhatId` holds an Opportunity or Account `Id`. The person is found by searching on `Email`, which Salesforce matches case-insensitively, and the outcome of that search and of the deal lookup decides which fields are filled.

**The match is unclear.** The skill has Claude show the owner `FirstName`, `LastName` and `Account.Name` to settle who is meant.

**The person is a Contact and the deal is known.** The contact's `Id` goes in `WhoId` and the opportunity's `Id` goes in `WhatId`.

**The person is a Contact and the deal cannot be resolved.** A contact-only activity is valid. Claude is told to log against the contact and state that the deal is unset.

**Only the deal is named.** A deal-only activity, with `WhatId` set and no `WhoId`, is also valid.

**The person is an unconverted Lead.** This case carries the single constraint on the two fields: a Lead `WhoId` requires an empty `WhatId`. Salesforce refuses an activity that names both a Lead and an Opportunity. The match is reported as a lead, the lead's `Id` goes in `WhoId`, and the owner is told that the deal is unset and attaches once the lead is converted.

**Neither field is set.** Such an activity is orphaned and cannot be seen from the deal, which is why the skill falls back to the contact when the deal is unknown.